**When a single organization blocks a cross-organization project report**

Four child organizations have access to project tags and a fifth doesn't. A request that uses the parent organization's key, groups by `claude_project_id` and reads all five returns `400`. The fix in Claude Platform's Usage and Cost Analytics API (reports by project are in beta, header `analytics-usage-cost-2026-08-24`) is to name the four that have access, which leaves the fifth out. Their IDs go in `organization_ids`, spelled `organization_ids[]` in curl, `organizationIds` in Java, `organizationIDs` in PHP, `OrganizationIds` in C# and `OrganizationIDs` in Go.